An engineer at a game studio has inherited a Claude-powered dialogue tool. He was told that the team connected its own cloud buckets to Anthropic, and his predecessor tracked their state in a spreadsheet that is now out of date. He wants to see the current state without asking around.

Those buckets are customer-owned storage for Enterprise Frontier Safeguards (EFS), which is in beta, and the Claude Console reports a status for each one. To find it:

1. Open the Data retention page at https://platform.claude.com/data-controls/retention.
2. Make sure **Organization** is selected at the top of the page.
3. Look under **Storage destinations**.

Every Amazon S3 or Google Cloud Storage bucket appears there with a status such as **Ready**, **Active**, or **Draining**. The engineer can read the state from Anthropic's own view and retire the spreadsheet.